**Which token a Zoom meeting bot should use**

A bot built on the Zoom Meeting SDK for Windows that joins meetings hosted outside its account needs authorization beginning March 2, 2026. For that case the recommended choice is to set `app_privilege_token` in JoinParam, the field that carries the App Privilege Token (OBF). The recommendation comes from zoom-meeting-sdk-windows, a skill in the partner-built Zoom plugin in anthropics/knowledge-work-plugins, which marks OBF as "Recommended for bots" among its three token options.